The Webex Suite MCP, listed in the Claude marketplace as Webex for Claude, names 21 tools. Five of them are for Vidcast video content and begin with the prefix `vidcast-`, such as `vidcast-search-videos`. The other sixteen are Webex tools that begin with `webex-`, such as `webex-list-meetings`, `webex-search-messages` and `webex-upload-file`.